**Q: Odd one: creating a new fast agent fails with `fast speed not supported for model`, yet my older fast agents on the same model run fine. What's going on in self-hosted Claude Managed Agents?**

Your server doesn't currently accept fast mode for that model. The error appears when you save an agent whose `speed` is `"fast"` and the server doesn't accept fast mode for the agent's model.

Agents saved earlier are treated differently. If the server stops accepting fast mode for a model, for example after you switch inference providers, existing agents run at standard speed with no error. Your older agents are working, but not in fast mode. For the new agent, leave `speed` out unless the server accepts fast mode for the model and the provider serves it that way.